"What exactly goes quiet?" asks the head of operations at a publishing house with several imprints on one Slack Enterprise Grid. Her developer wants Claude silent everywhere except a few editorial channels and has to write the staff announcement.

Making Claude Tag off by default, part of the approved-channels procedure for the Claude Tag API (beta, Claude Enterprise organizations only), has these effects:

- Claude turns off in channels that are in use, so approved channels must be turned on beforehand.
- Claude turns off in group direct messages.
- Claude might turn off in an approved channel that is shared across the Grid.

One-to-one direct messages are outside the procedure. To limit those, or the Grid's shared channels, follow [Limit Claude Tag to specific channels](https://claude.com/docs/claude-tag/admins/restrict-access#limit-claude-tag-to-specific-channels) in the Claude Tag documentation.